**Context window use by thinking in the Claude API**

The context window has to hold Claude's thinking, the reasoning that supported models such as Claude Opus 5.5 do before answering, because thinking counts against it. How much earlier reasoning remains in the window varies, as every Claude model follows its own rule for which thinking blocks from earlier turns it keeps. A block that stays counts as input at the length of the full thinking, not at the length of its summary. A block that the Claude API strips or drops is not billed.